**The conclusion of "Zero risk isn't the job"**

Jason Clinton, Anthropic's Deputy CISO, closes "Zero risk isn't the job: a CISO's guide to agentic AI" with the claim that "Waiting for zero risk means waiting forever." He notes that the web is adversarial and models are evolving fast, and he argues that organizations which learn to size and accept agentic risk now are the ones that get the advantage. Readers who want the controls, attestations and white papers behind the guide are directed to start at trust.anthropic.com.